**Is there anything in the Claude marketplace for working with DynamicWhere.ex, the .NET filtering library?**

Yes. The Claude marketplace lists a plugin that shares the library's name, DynamicWhere.ex. Its purpose is to help Claude write correct C# and JSON for the library. The library itself is a .NET package for dynamic filtering, sorting, paging, joins and grouping on Entity Framework Core (EF Core). Because the name is shared, it helps to keep the two apart: the library is what runs in a .NET project, and the plugin is what you add to Claude so that the C# and JSON it produces for that library are correct.